**Page 1, numbers, estimates and timing in the 5-Minute Final Review**

The 5-Minute Final Review, the pre-delivery check in the earnings-analysis skill of Anthropic's anthropics/financial-services repository, examines page 1 of an earnings update for a clear rating, an updated price target and compelling key takeaways. It asks whether the reported results match the company's press release exactly. It also confirms that old vs. new estimates are clearly shown with the changes explained, and that the report is being published within 48 hours of earnings.